**Q: What fields should I expect back after archiving a Claude Managed Agents memory store on Bedrock? I'm sketching out my response handling.**

The example 200 response of the beta endpoint `POST /anthropic/v1/memory_stores/{memory_store_id}/archive` on Amazon Bedrock is a memory store object with eleven top-level fields: `id`, `archived_at`, `backend`, `created_at`, `created_by`, `description`, `metadata`, `name`, `resource_arn`, `type` and `updated_at`. The `type` value is `"memory_store"`.

```json
{
  "id": "memstore_01Wf3kQ8tZxB2mVr7HcJ4aNd",
  "archived_at": null,
  "backend": {
    "type": "managed"
  },
  "created_at": "2026-03-15T10:00:00Z",
  "created_by": {
    "arn": "arn:aws:iam::111122223333:role/ExampleRole",
    "role_id": "AROAEXAMPLEID",
    "type": "role_actor"
  },
  "description": "Per-user preferences and project context.",
  "metadata": {},
  "name": "User Preferences",
  "resource_arn": null,
  "type": "memory_store",
  "updated_at": "2026-03-15T10:00:00Z"
}
```

The object's type name is `BetaManagedAgentsBedrockMemoryStore`. The archive action itself is irreversible.